**Q: I administer Claude Code for my team and we set an `availableModels` allowlist. Is there a way to make the "Default" model choice obey it too?**

Yes. Claude Code 2.1.175 added a managed setting called `enforceAvailableModels` for this purpose. When it is enabled, the `availableModels` allowlist also constrains the Default model. If Default would resolve to a model that the list disallows, Claude Code falls back to the first allowed model instead, so the order of your list decides what those users get. The setting also locks the list from below: with it enabled, user or project settings can no longer widen a managed `availableModels` list. Both effects apply only when `enforceAvailableModels` is turned on.